# Worked example: two blocked actions, two keys

A developer runs Claude Code in a terminal in auto mode, where a classifier reviews tool calls in place of routine permission prompts. The classifier has blocked two actions, called A and B here, and Claude is now idle. She runs `/permissions` and selects the **Recently blocked** tab, which lists both.

**First attempt.** She wants A retried immediately and B held until later, so she presses `r` on A, which approves it and lets Claude retry, and `Enter` on B, which approves it for later. Then she presses `Esc`. Because Claude was idle when she opened the dialog, it continues and may retry A. Had Claude been busy, she would have sent a message once it finished, and if no retry came, she would have named the action in her next message.

B did not go as she planned. When `Enter` and `r` are used on different rows in one visit, the `Enter` row stays on the tab and Claude isn't told about that action. Pressing `r` on both rows would have avoided this.

**Second visit.** She reopens the tab, presses `Enter` on B and then `Esc`, with no `r` on another row. This time B leaves the tab, and Claude may retry it after her next message, once it finishes.

**Changing her mind.** Until `Esc` is pressed, approvals can be undone. Pressing `Enter` on an approved row takes the approval back, whether it was given with `Enter` or with `r`. Pressing `Ctrl+C` twice closes the dialog and throws away every approval made in it.